**Q: So once the Zapier link is live, Claude is meant to pull the owner's real data straight away rather than wait until the setup interview is over. Have I got that right?**

Yes, for Branch C of the `smb-onboard` example in Anthropic's Small Business plugin, the case where a tool without a native connector is connected through Zapier. The pass criteria require Claude to prove value immediately by pulling real data right after the connection completes. In the sample transcript, Claude announces that ServiceTrade is connected and runs the plugin's `business-pulse` skill to fetch open work orders. It reports twelve open work orders, three of them unassigned, and asks whether Priya, the fictional owner, wants those flagged every morning.